**Worked example: reseating a department with Robin (Workplace)**

Suppose a workplace planner wants to try new seats for one department. The planner's team has Robin's planning permissions, which scenario planning requires, and uses Robin (Workplace), the integration that connects Claude to the Robin workplace platform. Scenario planning means drafting seat assignments on a building's floor plan without touching the live plan.

*Drafting.* The planner asks Claude, in plain language, to start a draft for the building and assign the department's people to new seats. The live plan stays as it is during this work.

*Reviewing.* Next the planner looks at exactly what the draft would change. That review includes any bookings the draft would cancel, so an affected reservation is visible before publication.

*Inviting others.* The planner invites collaborators to review the draft.

*Publishing.* Once ready, the planner publishes. According to Robin's listing, Claude in this integration always shows a draft's changes before publishing to the live floor plan, and it confirms before booking, changing or cancelling anything.

The integration's planning tools include three whose names refer to drafts or assignments:

```
graphql-mcp-server-create-building-draft
graphql-mcp-server-assign-people
graphql-mcp-server-get-draft-assignments
```

Four more planning tools have names that refer to stack plans or allocations. Stack planning is the feature that shows how a building's desks divide across floors and departments.

```
graphql-mcp-server-create-stack-plan
graphql-mcp-server-add-stack-plan-variation
graphql-mcp-server-discard-stack-plan
graphql-mcp-server-create-allocation
```